**A reviewer flagged `"type": "content", "content": [...]` in my Claude API payload as a copy-paste slip. Should one of them go?**

Keep both, since they do different jobs. In the `source` of a custom content document, which is the document type that lets you define the citable chunks, the first `content` is the value of `type` and says what kind of source this is. The second is a field name, and it holds the list of blocks:

```json
"source": {
  "type": "content",
  "content": [
    {"type": "text", "text": "First chunk"},
    {"type": "text", "text": "Second chunk"}
  ]
}
```

A plain text document looks different: its source has `"type": "text"`, a `media_type` of `text/plain` and a `data` string. Each text block in the custom list becomes one chunk that Claude can cite.